An architect who builds virtual walkthroughs of buildings wants clients to talk over video while touring a model. He has installed the partner-built Zoom plugin for Claude from Anthropic's knowledge-work-plugins repository and looks for a command to call up the Unreal Engine guidance directly.

The frontmatter, the header block at the top of the `zoom-meeting-sdk-unreal` skill file, marks the skill as not user-invocable and lists five trigger phrases:

```yaml
user-invocable: false
triggers:
  - "meeting sdk unreal"
  - "zoom unreal sdk"
  - "unreal zoom wrapper"
  - "blueprint zoom sdk"
  - "unreal meeting integration"
```

Two of the phrases concern the wrapper layer, one naming the wrapper and one naming Blueprint. For something he can type as a slash command, the Zoom plugin's README offers separate workflows, such as `/start`, which takes a Zoom app idea and routes it to the right product and build path.